# Planning Scenario: Nine Stores, One Session, Disposable Sandboxes

A research team runs Claude Managed Agents on its own hosts and starts a fresh sandbox for every session. Its draft plan has four items, and each one meets a rule of memory stores in self-hosted sandboxes. The feature is in beta on the Claude API with the header `managed-agents-2026-04-01`.

*Attach nine topic stores to each session.* The ceiling is 8 memory stores per session, so at least one has to go. The rest are listed in `resources` at session creation (`Resources` in C# and Go), exactly as for a cloud environment.

*Bind-mount memory directories so that nothing disappears with the sandbox.* This work is unnecessary, because the memory store, not the sandbox, keeps every memory's lasting copy. What the sandbox image does need is a writable `/mnt/memory`.

*Assume transcripts go away with the sandbox.* They do not. Sessions are stateful resources, and transcripts stay until someone deletes them. The feature is also ineligible for zero data retention (ZDR), apart from self-hosted Managed Agents under Legacy ZDR.

*Use `claude-sonnet-4-6` today and try other models later.* That model is supported. The other Sonnet choices are `claude-sonnet-5`, `claude-sonnet-5-5` and `claude-sonnet-5-6`. Opus offers `claude-opus-4-5-20251101`, `claude-opus-4-6`, `claude-opus-4-7`, `claude-opus-4-8`, `claude-opus-5`, `claude-opus-5-5` and `claude-opus-5-6`. For Haiku there are `claude-haiku-4-5-20251001` and `claude-haiku-5-5`. The Fable models are `claude-fable-5`, `claude-fable-5-1` and `claude-fable-5-2`, and the Mythos models are `claude-mythos-preview`, `claude-mythos-5`, `claude-mythos-5-1` and `claude-mythos-5-2`.

The revised plan attaches eight stores, drops the bind mounts, adds transcript deletion as a separate task and keeps the model.